**Hooks in the Databricks plugin for Claude**

`PostToolUse`, `SessionStart` and `UserPromptSubmit` are the three hooks included in the Databricks plugin for Claude. Each hook runs at a particular moment: `PostToolUse` runs after a tool call, `SessionStart` runs when a session starts, and `UserPromptSubmit` runs when a prompt is submitted. They are listed alongside the plugin's skills and its `/doctor` and `/setup` commands.